**Q: Could a script running inside a Claude Code cloud session dig my GitHub credentials out of the VM?**

In an Anthropic-hosted Claude Code cloud session, the credentials aren't in the virtual machine (VM) to be found. GitHub credentials are stored encrypted on Anthropic's servers and never enter the VM.

The session can still reach GitHub because its GitHub traffic passes through an Anthropic proxy, and that proxy attaches the credentials on the server side. The request leaves the VM without them and gets authenticated afterward. This describes Anthropic-hosted sessions; a self-hosted environment runs on infrastructure your organization controls.